**Q: A colleague's router gives Claude Opus 5 its own system prompt and gets no prefix errors. I thought per-model prompts always broke preserved thinking?**

They break it only in some pairings. The Claude API's prefix check compares the content before a replayed `thinking` block with the conversation record in that block's signature. A per-model system prompt or tool set passes when the other model's blocks carry no conversation record, which has been observed with Claude Opus 5. Blocks that the current model cannot read are never prefix-checked either, because the model check runs first and drops them. The break happens when one model that runs the prefix check reads blocks from another that runs it, as with Claude Opus 5.5 reading Claude Sonnet 5.5 blocks. Those pairs need the same `system` and `tools`.